To print a short sample of an organization's members from the terminal, say 10 at most, the `ant` CLI needs a flag that stops the listing. On most `ant` list commands that flag is `--max-items`, while `--limit` only sizes each page. The Claude Admin API lists for members, invites, workspaces, workspace members and API keys work differently, because `--limit` itself caps what they return. The command for the sample is therefore:

```bash
ant beta:organization:users list --limit 10
```